A coworking-space operator changed how staff sign in to its room-booking agent deployment two weeks after upgrading. It also rotated a credential and took a role away from the front-desk group. Now the servers must return to the earlier version, using configuration files that predate all three changes.

When rolling back self-hosted Claude Managed Agents, those old files need edits first, because they can hand back access that was taken away. Replace `auth.issuers`, the sign-in issuers setting, with its current value; otherwise one person might be able to pass as another. Update each credential that was replaced during or after the upgrade. Then compare old and new files and remove any access that the new ones don't allow, such as the front-desk group's role or an allowed host.